**How do I archive just one thread in a Managed Agents session?**

Call the Archive Session Thread endpoint, one of the beta sessions endpoints in the Claude API. Send a `POST` to `/v1/sessions/{session_id}/threads/{thread_id}/archive`. The path carries two string parameters: `session_id` for the Managed Agents session and `thread_id` for the thread inside it that you want archived. A thread is one execution thread within the session, so you need both IDs to address it.

```bash
curl https://api.anthropic.com/v1/sessions/$SESSION_ID/threads/$THREAD_ID/archive \
    -X POST \
    -H 'Content-Length: 0' \
    -H 'anthropic-version: 2026-10-21' \
    -H 'anthropic-beta: managed-agents-2026-04-01' \
    -H "Authorization: Bearer $ANTHROPIC_API_KEY"
```

The response is the session thread object.